After Claude uses a connector's tool through a Claude Enterprise MCP tunnel, you have 2 minutes to look for the call, because the check commands read only that much recent log. A Docker Compose install is checked from its deployment directory:

```bash
docker compose logs --since 2m mcp-proxy | grep "request completed"
```

A Helm install named `mcp-tunnel` uses this command:

```bash
kubectl -n mcp-tunnel logs -l app.kubernetes.io/component=gateway \
  -c mcp-proxy --prefix --tail=-1 --since=2m | grep "request completed"
```

Both pull `request completed` lines from `mcp-proxy`.